The conversation in `messages` is the only record that the Claude Messages API consults for an async tool call. Async tools, a stable feature on select models such as Claude Opus 5.6, let an application mark a slow call as running and deliver its outcome later. The API works out whether such a call is open by reading the conversation and nothing else. During a wait it holds no connection open and measures no timeout, and it offers no report of the calls that are still running.